A frontend developer named Hana is sketching a spending chart for the Claude Agent SDK email agent demo. Her notes mix two things together: the description of the chart as a reusable widget, and the particular copy that appears in a conversation.

The undated, proposed UI State and Components Specification for the demo splits these into two TypeScript types. UI state is the persistent data that a component displays.

```typescript
interface ComponentTemplate {
  id: string;
  name: string;
  description?: string;
  stateId: string; // Which UI state this component uses
}

interface ComponentInstance {
  instanceId: string;
  componentId: string;
  stateId: string;
}
```

Hana would describe her chart once as a `ComponentTemplate`, with a `stateId` such as `"financial_dashboard"` naming its data and an optional `description`. A copy shown in chat would be a `ComponentInstance` with its own `instanceId`, a `componentId` and a `stateId`. The proposal's implementation checklist is unchecked.